A text-adventure game has Claude call tools to track rooms and items. The designer wants the story so far condensed at the end of each chapter, a moment only the game logic can recognize.

Compaction on demand fits, because the application picks when the conversation is compacted. The tool runner, the beta SDK helper that executes Claude's tool calls, has a helper for it. After the call, the runner compacts ahead of its next turn. The name varies by language: `compact_before_next_turn()` is the default form used in Python, Ruby writes `compact_before_next_turn`, TypeScript, Java and PHP use `compactBeforeNextTurn()`, and C# and Go use `CompactBeforeNextTurn()`.

```python
for message in runner:
    if chapter_finished(message):  # the game's own check
        runner.compact_before_next_turn()
```

The call needs a beta header. It is also unavailable while the runner's `context_management` contains a `compact_20260112` entry, which configures threshold compaction.